Choosing between two Atlassian plugins depends on where Claude Code is running. People who use Claude Code in the browser are directed to the Atlassian Rovo MCP plugin. For the terminal or the desktop, the purpose-built option is Atlassian Teamwork Graph CLI, and it is that plugin's own marketplace listing that sends browser users to Rovo MCP instead.